**If I delete the org-wide installation setting on one of our plugins, that wipes all the per-group settings too, right?**

No, the groups keep theirs. In the Claude Plugins API, available to Claude Enterprise organizations without HIPAA readiness enabled, calling Remove Plugin Installation Setting with the `organization` target does two things: the Plugin goes back to its marketplace's default installation setting, and every RBAC Group's setting for that Plugin stays where it was.

```
DELETE /v1/organizations/plugins/{plugin_id}/installation_settings/organization
```

To clear a group's setting as well, make a separate call with that group's ID (prefixed `rbac_group_`) as the target, and send those calls one at a time. If the Plugin already inherits its marketplace's default, it has no `organization` setting to remove and the call returns 404.